An open-source volunteer has fixed a bug in the Anthropic SDK for Go and, along the way, typed out a list of names by hand. Before opening the pull request she asks what else a reviewer will look for.

Three rules in the `REVIEW.md` of anthropics/anthropic-sdk-go apply, each reported as Important. If the logic she fixed exists more than once, a fix made to only one copy is flagged, so she should look for the duplicates. A behavior change needs a test that fails before the change and passes after it; without one, it is flagged. Finally, a hand-written list of fields, variants or names that generated code also carries is flagged when a missed member would cause a bug and there is no tripwire test, meaning a test that catches the missed member.